**Code review: a "Previous page" button for organization webhook endpoints**

The change adds backward navigation to an admin screen built on the Claude API's beta operation `GET /v1/organizations/webhooks`. The button sends the current page's `first_id` as `before_id`:

```bash
curl "https://api.anthropic.com/v1/organizations/webhooks?limit=2&before_id=$FIRST_ID" \
    -H 'anthropic-beta: webhooks-2026-10-07' \
    -H "Authorization: Bearer $ANTHROPIC_API_KEY"
```

**Blocking: `before_id` does not step back one page.** It returns the first `limit` endpoints that come before the cursor in list order, not the `limit` endpoints adjacent to it. Take eight endpoints, labelled 1 (oldest) to 8 (newest). No `order` is set, so the default `desc` applies and the list, sorted by `created_at`, runs 8, 7, 6, 5, 4, 3, 2, 1. With the cursor on endpoint 4 and `limit=2`, the response holds 8 and 7, whereas the button needs 6 and 5. In that response `has_more` is `true` because of 6 and 5 alone: with `before_id`, only endpoints ahead of the cursor are counted.

**Suggested fix.** Navigate with `after_id` only. Passing a response's `last_id` as `after_id` yields the page immediately after that endpoint, so the screen can remember the cursor used for each page and resend an earlier one to go back.

**Minor: page size.** Two items per page is small. The `limit` parameter allows up to `100`, and its default, `0`, means 20 items.

**Minor: sort direction.** If the screen should show the oldest endpoints first, add `order=asc`. The only accepted values are `"asc"` and `"desc"`.